**I was told we can't ship Claude Desktop to any Windows machine until all the virtualization prerequisites are done. Some of ours are months away. Is the rollout stuck?**

No. Claude Desktop for Claude for Government can go onto Windows devices that don't yet meet the virtualization requirements for Cowork, the app's agentic workspace. Before deploying, have a tenant administrator or organization owner set **Claude Desktop home** to **Chat only** under Product availability for the users of those devices; a directory group is one way to target them. Note that the setting follows the user, so those people lose Cowork on ready computers too. Once the devices meet the requirements, reset **Claude Desktop home**.